**Update External Key (Claude API)**

Update External Key is the Claude API operation that changes an existing external key config. It performs a partial update: any field that the request omits is left unchanged. The operation uses the POST method, with the config's ID placed in the path:

```
POST /v1/organizations/external_keys/{external_key_id}
```

It belongs to the External Keys group of endpoints.